**Claude Team: do old chats auto-delete?**

No. The Claude Team plan has no auto-delete, so a conversation stays in your organization's account until the staff member who had it deletes it. Claude Enterprise works differently in one respect: a conversation there stays until the staff member deletes it or until the organization's retention period removes it. If you are on Team and want old conversations cleared out, that depends on staff deleting them, so it is worth putting the expectation in your AI use policy. A retention period that removes conversations on its own is an Enterprise feature.